**How a Claude response points to characters in a plain text document**

When a Claude API response backs a claim with a passage from a plain text document, the pointer is a character range. The `text` block holding the claim has a `citations` array, and each entry for such a document has type `char_location`. For a document titled "My Document" containing "The grass is green. The sky is blue.", the first sentence, with its trailing space, spans characters 0 up to but excluding 20:

```json
{"type": "char_location", "cited_text": "The grass is green. ", "document_index": 0, "document_title": "My Document", "start_char_index": 0, "end_char_index": 20}
```